A credit analyst prefers to get results straight from the company that reported them, but she isn't sure where on a corporate website the announcement lives, or what to do when the site is confusing.

The earnings-analysis skill's workflow, in the earnings-reviewer plugin of Anthropic's anthropics/financial-services repository, points to the investor relations site, at `investor.[company].com` or `[company].com/investors`. There Claude is told to open "Press Releases," "News" or "Earnings," sort by date to find the most recent release, and look for keywords such as "earnings," "results," "financial results" and "quarterly results."

When the investor relations site is unclear, the workflow offers alternatives. One is a web search such as `[Company name] latest earnings results`. Another is SEC EDGAR, where Claude searches for the company and checks the most recent 10-Q (quarterly) or 10-K (annual) filing date.